"The fetch counter is broken," says a bug ticket at a plant nursery. Its agent, built on Claude Managed Agents (beta), searched for seed suppliers and then opened many of their catalog pages, yet the usage panel shows zero pages fetched.

The counter is behaving as designed. In a `session.usage` event, `server_tool_use.web_fetch_requests` reads `0` because web fetch requests have no per-request charge and the platform doesn't meter them.

Searches are treated differently. Each one is counted in `server_tool_use.web_search_requests` and priced per request into the session's list cost, the running total at public list rates that a budget is compared against. The rate is $10 USD per 1,000 searches. The developer can close the ticket, drop the fetch figure from the panel and display the search count. Model tokens and session running time also count toward list cost.